**The four core concepts of Claude Managed Agents**

Claude Managed Agents, Anthropic's hosted runtime for stateful, tool-using agents, rests on four concepts:

- **Agent**: the model, system prompt, tools, MCP servers, and skills.
- **Environment**: a configured container template, covering packages and network access.
- **Session**: a running agent instance within an environment, which performs a specific task and generates outputs.
- **Events**: messages exchanged between the application and the agent, such as user turns, tool results, and status updates.